# What "empty" means in the browser use tool

Empty values appear in several places in the Claude API's browser use tool (`browser_toolset_20260801`), and each one carries a different meaning. Most involve `browser_state`, the block an application returns to describe its tabs.

**An empty `input` on `new_tab` is normal.** The member takes no arguments. The application opens a tab, makes it active, and returns all open tabs with exactly one `tab_opened` state change pointing at the active entry.

**An empty `title` is acceptable.** The entry `{"tab_id": "tab-3", "title": "", "url": "about:blank", "active": true}`, paired with `"state_changes": [{"type": "tab_opened", "tab_id": "tab-3"}]`, yields `Created new tab with tab_id: tab-3, URL: about:blank. It is now the current tab.`

**An empty `tabs` array states that nothing is open.** In answer to `list_tabs`, Claude is given `No tabs available`. With tabs present, the text is `Available tabs:` and then one line per tab, indented two spaces, holding the identifier, the title in quotes and the URL in parentheses. The active tab's line alone ends in the marker, as in `• tab_id tab-1: "Documentation" (https://example.com/docs) (current)`.

**An empty `state_changes` array is rejected.** Omit the field instead.

**An absent block means there is no tab state to report.** Absence is also required on any result with `is_error: true` and on results for calls that aren't browser member calls. Where the block is allowed, a `tool_result` contains at most one.

**An empty log proves little.** The optional members `read_console` and `read_network` return only entries gathered since the previous read of that tab, and gathering starts when the browser automation attaches. A tab that was open before attachment may have had heavy traffic and still return nothing.